**Getting an abandoned draft back after sending something else in Claude Code**

Say you wiped a long prompt with `Ctrl+C`, sent a different message or ran a command, and now want the long prompt again. In Claude Code v2.1.292 or later, step back to it with the `Up` key. Any text or images pasted into it are retained too. Two limits apply: only the latest ten cleared drafts are held, and they last for the current session, disappearing once you exit Claude Code.